Dispatchers at a freight brokerage ask their agent, built on Claude Managed Agents, to collect carrier quotes through a tool that takes several minutes. While it runs, a dispatcher types "the pickup moved to Thursday" and hears nothing until the quotes are back.

That wait is the default behavior. Without async tools, a Managed Agents agent does nothing else until its tool calls have results. With async tools, the agent can keep working and answer messages while calls run, so the dispatcher's note doesn't have to sit behind the quote lookup.

A session has async tools only if it was created with them, by passing `async_tools={"type": "enabled"}` to `client.beta.sessions.create` in the Python SDK. The agent's model has to support them. They also change how the client must answer calls, and they can add runtime and token cost.